# Plan review: an integration on a HIPAA-ready API organization

**The proposal.** A team building on a HIPAA-ready Anthropic API organization plans to upload documents with the Files API, attach instructions through the Skills API, process requests with the Batch API, estimate sizes with the Token Counting API, and operate a desktop with Computer Use.

**Blocking: Files API, Skills API and Batch API.** The Batch API, the Files API (beta) and the Skills API (beta) are outside Anthropic's Business Associate Agreement (BAA), and HIPAA-ready API users can't access them. All three steps need a redesign.

**Approved: Token Counting API and Computer Use.** Both are covered as Eligible Services, as are the Models API, the Org Management API and the Compliance API. The coverage applies to versions of the BAA accepted after 4/1/26, so confirm when the organization accepted its agreement.

**Correction: skills in Claude Enterprise are a different feature.** The proposal assumes that an Owner can unlock the Skills API by turning on the Skills setting. That setting belongs to a HIPAA-ready Claude Enterprise organization with the HIPAA configuration applied to Claude Code (local mode) and Claude Cowork (local mode), and it is found in the "Policy" tab of Organization settings > Plugins & skills. It controls skills that ship with Claude Code, skills in a member's Claude account (member-uploaded or organization-provided) and the organization plugin marketplace. Those three are off until Skills is turned on, and the BAA covers none of them once they are on.